A warehouse help desk bot already has a working routine for long tickets. It makes a summarization call, throws away the entire history and carries on from the summary alone. The team wonders whether Claude Platform requires them to replace it.

Keeping it is a valid option. Running your own summarizer fits when you already have one and it replaces the whole history with the summary. It needs no beta header and no parameter, because it runs in your code.

The team continues to own three pieces: the summarization call, its prompt and the history rewrite. They send the summary back to Claude as a message of their own.

The alternative is compaction, the Claude API's beta feature in which Claude writes the summary on the server. The difference would matter if they began keeping some turns: on models with preserved thinking, kept turns lose their thinking under a homemade summarizer.